**Where do I see what we've spent? We use Claude through the Anthropic-managed Google Cloud offering, and I was about to try `cost_report`.**

Skip that endpoint. On Claude Models on Google Cloud (Anthropic managed), the legacy Usage and Cost API offers only its usage endpoint, so `/v1/organizations/cost_report` isn't available to you.

You have two places to get cost data instead. For programmatic access, use the Usage and Cost Analytics API, which is in beta. To look at the numbers without writing code, open the **Cost** page in the Claude Console at `platform.claude.com/spending/cost`. The usage endpoint remains available for token counts and usage patterns, called through the organization-level base URL with Google Cloud credentials.